**When content an agent reads contains orders**

Suppose an agent opens a ticket that holds concealed instructions and then follows them. The name for this attack is prompt injection. In Claude Managed Agents, which is in beta, supported models such as `claude-sonnet-5-5` and `claude-haiku-5-5` have inherent resilience against these attempts, but that resilience does not count as a security control. What bounds the damage from a successful attempt is the set of security settings configured on the Managed Agents deployment.